**One task or chat without memory**

Sometimes a user wants a single piece of work to start fresh, with Claude neither drawing on its notes nor adding to them, while memory stays on everywhere else. In Claude Desktop on third-party (3P), where sessions run on the device, the user does this when starting a new task: open the message box's **+** menu and switch off **Memory**. From Claude Desktop 20.3155.0 onward, a new chat can be started without memory in the same way.